**Q: We're rolling out the Claude apps gateway. I assume I still have to push telemetry settings to every developer's laptop, right?**

No. The Claude apps gateway is a self-hosted service that runs in your Google Cloud project between Claude Code and Claude on Google Cloud, and it handles this centrally. You set a telemetry destination on the gateway, and it switches telemetry on for developers who are signed in, so no per-machine configuration is needed.

The gateway also handles identity on the exported data. Every export is tagged with the developer's verified email and their identity provider (IdP) groups, taken from the sign-in itself. Those tags do not come from values configured on the client side.